Oskar built a small chat bot that thanks whoever supplied a new service credential once it goes live. Every message thanks the same person, the organization's owner, although several engineers supplied the secrets.

The bot reads `actor` from the wrong event in the Compliance API feed. On `ccr_agent_proxy_provisioning_link_enabled`, the actor is the organization owner who enabled the credential. The teammate who handed it in through the agent proxy provisioning link, a one-time link that lets a non-owner submit a credential, is the actor on the earlier `ccr_agent_proxy_provisioning_link_submitted` event.

Oskar can request both types:

```
GET /v1/compliance/activities?activity_types[]=ccr_agent_proxy_provisioning_link_submitted&activity_types[]=ccr_agent_proxy_provisioning_link_enabled
```

Both activities carry `link_id` and `credential_id`, so the bot can pair an enabled event with its prior submitted event and take the submitter from there.